Daniel will present two back-to-back cohorts of Agent Battle, the Minecraft workshop in anthropics/cwc-workshops. A colleague deployed the event server, and Daniel has no terminal access to it.

He does not need any, because nothing during an event requires shell access or a redeploy. He opens `<EVENT_URL>/admin`, the web admin panel, and signs in with `ADMIN_KEY`, the facilitator key. The controls follow the course of the event:

- **Open window** at GO, since scores only count while the window is open.
- **Close window** to freeze the board for the prize ceremony.
- **Reset board** between cohorts or sessions.
- **Download backup** before anything risky, and **Restore** if needed.
- The **Connected bots** table shows live who is actually up.

After the first cohort's prizes, he resets the board and opens the window again at the next GO.